**Two OAuth threats, two defenses**

Cross-Site Request Forgery (CSRF) and authorization code interception are separate threats to an OAuth flow, and a Zoom integration can defend against both at once. The defense against CSRF is the `state` parameter, which the app compares in the callback with the value it saved earlier. Interception of the code is handled by PKCE, where a `code_challenge` goes out with the authorization request and a `code_verifier` accompanies the token exchange. "For maximum security, use both" is the advice of the OAuth state-parameter guide in the partner-built Zoom plugin (Anthropic's knowledge-work-plugins repository).